**Copying Zoom Meeting SDK DLLs to the build output on Windows**

An app built with the Zoom Meeting SDK for Windows needs the SDK DLLs in its output directory in order to run. A Post-Build Event in Visual Studio copies them there from the SDK's `bin` folder:

```cmd
xcopy /Y /D "$(SolutionDir)SDK\$(PlatformTarget)\bin\*.*" "$(OutDir)"
```

If the DLLs were never copied, running the app reports "sdk.dll not found". The Windows reference of the Zoom plugin, in Anthropic's knowledge-work-plugins repository, pairs that error with this command.